A restaurant group generates its digital menu boards with Claude Opus 4.8 and its staff-rota pages with Claude Sonnet 5. One developer maintains both prompts and hopes that a single checklist can serve the two.

The topics in Anthropic's two prompting guides overlap almost completely. "Prompting Claude Opus 4.8" covers response length, effort and thinking-depth calibration, tool use triggering, literal instruction following, subagent control, and design and frontend defaults. "Prompting Claude Sonnet 5" lists the same topics except subagent control, and it presents them as differences from Claude Sonnet 4.6.

A shared checklist can therefore have five common headings, plus subagent control for Claude Opus 4.8 only. The advice under each heading should still come from each model's own guide, because a technique that names a model is treated as measured on that model.